**`"next_user_message"` includes tool-result turns**

`"next_user_message"` is the `clear_at` value that ends a turn-scoped system message in the Claude API (beta `mid-conversation-system-clear-at-2026-08-21`). The triggering message need not contain anything a person typed. A user message made up solely of `tool_result` blocks qualifies, so in a tool loop the reminder below is cleared as soon as the harness sends back the next set of tool results.

```json
{"role": "system", "clear_at": "next_user_message", "content": "Prefer read-only commands."}
```